Typically 2-3 weeks for IOIs (first-round indications of interest) and 3-4 weeks for final bids: these are the periods suggested for buyers in a sell-side M&A process, under the principle that a deadline should be firm but reasonable. The figures are described as typical, and they come from the notes of process-letter, a skill in Anthropic's Investment Banking plugin in the GitHub repository anthropics/financial-services.